**Allowed domains for admins and a new Routines layout**

The allowed-domains list offered by the environment dialog on claude.ai/code also appears in admin settings, as the Custom network access option of the Cloud environments editor. Separately, the calendar view was taken off the Routines page on claude.ai/code, whose new layout has two tabs, Yours and Templates. Both changes were made to Claude Code on the web in the Claude Code 2.1.271 release.